Looking up a file's metadata, as opposed to its content, is a separate operation in the Files API used with Claude Managed Agents. A `GET` on `/v1/files/{id}` returns the metadata, whereas the content is at the longer path `/v1/files/{id}/content`. For the metadata lookup, the SDK method, in its TypeScript spelling and under the beta namespace, is `client.beta.files.retrieveMetadata(id)`.